The Claude Customer Support Agent quickstart, from Anthropic's anthropics/claude-quickstarts repository, lists six key features in its README:

- AI-powered chat using Anthropic's Claude model
- Amazon Bedrock integration for contextual knowledge retrieval
- Real-time display of thinking and debug information
- Knowledge base source visualization
- User mood detection with appropriate agent redirection
- A highly customizable UI built with shadcn/ui components